`stop_reason` decides when new input is safe in a Claude Messages API conversation with a waiting server tool. As long as the value is `tool_use` or `pause_turn`, keep continuing the turn. Once a response returns any other value, append your input as a new user message in the same `messages` list. Placing it after the `tool_result` blocks fails with a 400 error, because that content ends Claude's turn while the server tool is still waiting.